A Slack channel in Claude Tag can show bundles that nobody added to it directly. They come from name-pattern rules, and when both an all-workspaces rule and a rule on the channel's workspace match, the bundles from each apply together. You'll find them as rows alongside directly added bundles in the **Claude's access** table on the channel's page. Because individual channels don't take rules, the place to change those attachments is the channel rule itself.